/revise-claude-md is a command supplied by the CLAUDE.md Management plugin in the Claude marketplace. It helps a user capture learnings at the end of a session. The plugin's listing gives three kinds of learning as examples: bash commands discovered, code patterns followed and environment quirks encountered. The command is written like this:

```
/revise-claude-md
```